**Making text comparable with math**

Comparing two passages of text mathematically becomes possible when each is expressed as numbers that capture what it means. Such a numerical form is called an embedding. After a document has been split into chunks, the retrieval-augmented generation (RAG) flow in Claude Academy's course "Claude with Google Cloud's Vertex AI" produces one embedding per chunk as its second step. The Python call passes all the chunks to the course's `generate_embedding` function:

```python
chunks = chunk_by_section(text)
embeddings = generate_embedding(chunks)
```